**Lyrenth and the AIDocument**

Lyrenth is a plugin listed in the Claude marketplace for reading web pages. It takes any public URL and returns what Lyrenth calls an AIDocument, which is a clean, token-efficient version of the page. An AIDocument consists of Markdown text together with the page's title, its description and its structure. Navigation and boilerplate are stripped out during the conversion, so they are not part of what comes back.

The saving is reported on every read. Lyrenth attaches a provenance header to each result, and that header gives two pieces of information: the token count, and how much smaller the result is than the raw page. A reader of the output can therefore see the size of the document and the reduction without measuring either one separately.

Two pieces of infrastructure sit behind the plugin, according to Lyrenth's marketplace listing. The first is a shared cache through which reads resolve. When many agents want the same page, Lyrenth says, the cache lets that page be served "without hammering the origin", meaning the site that hosts it. The second is a web index that Lyrenth describes as independently built. The company puts its size at over 1.9 billion pages and says it is growing by about 50 million pages a day. Both figures are Lyrenth's own claims about its service.